Some nights the worker process behind a real-estate listing generator never exits. Other nights it quits while the agent is still waiting on it. The developer has been patching both problems with a fixed timer.

Claude Managed Agents gives clear signals that make the timer unnecessary. A session, meaning one run of the agent, emits status events on its event stream, and the client's loop should break in exactly two cases:

- The event is `session.status_terminated`.
- The event is `session.status_idle` and its `stop_reason` is anything other than `requires_action`.

An idle event with `requires_action` is the exception: the loop keeps going, so the client can supply what the session needs. Watching only for termination explains the hanging nights, and breaking on every idle event explains the early exits. One breaking reason, `budget_reached`, is not terminal, and changing or removing the budget resumes that session.